**Q: My plan for Claude Cowork is to polish my prompts first and hook up other tools later. Does that match what HubSpot's product leaders recommend?**

It is the reverse of what Daniel Jacobson advises. Jacobson, Director of Product Management for Developer Products at HubSpot, told teams to "connect everything" and to wire up connectors, the integrations that link Claude to other tools, before spending time on prompting. This was the second of Jacobson's three pieces of advice on Claude Cowork. In Jacobson's view, the leverage isn't the model but the model with access to Slack, transcripts, Calendar, the issue tracker and Gmail. Jacobson added that a daily briefing that pulls live data is worth ten generic productivity tools.